**Removing a Plugin from the command line**

To erase a Plugin and all of its versions permanently from a terminal, a Claude Enterprise organization needs the Plugin's ID and an Admin API key that has the `write:plugins` scope. With the ID in `PLUGIN_ID` and the key in `ANTHROPIC_API_KEY`, one curl command does the job:

```bash
curl https://api.anthropic.com/v1/organizations/plugins/$PLUGIN_ID -X DELETE -H 'anthropic-version: 2026-10-21' -H "Authorization: Bearer $ANTHROPIC_API_KEY"
```

The `anthropic-version` header is required here because no `anthropic-beta` header is sent. This request targets the Delete Plugin endpoint of the Plugins API.